**Frequently asked questions: Claude Code numbers and the two analytics APIs**

*Both APIs report Claude Code activity. Are they the same thing?*
No. The Claude Code Analytics API and the Claude Enterprise Analytics API are separate product analytics APIs from Anthropic. They sit side by side under the Admin API reference, yet each takes its own key type, created in a different place by a different role. The deciding question is which Claude product your organization manages.

*We build on the Claude Platform. What do we get?*
The Claude Code Analytics API, which is part of the Admin API, serves you. It returns daily productivity metrics for each Claude Code user: sessions, lines of code, commits, pull requests, tool acceptance, and estimated cost by model. It takes a Console Admin API key.

*We are a Claude Enterprise organization. What do we get?*
Your API is the Claude Enterprise Analytics API. Its scope is wider than coding: it reports engagement, adoption, and cost data for the whole organization across Claude products, including chat, projects, and Claude Code. It authenticates with an Analytics API key, which is created in claude.ai.

*Can my `sk-ant-admin01-...` key read the Enterprise data?*
It cannot. That prefix marks a Console Admin API key, and a Console Admin API key has no access to the Claude Enterprise Analytics API.

*What if we have both products?*
An organization that uses the Claude Platform and Claude Enterprise can provision both keys. The Console Admin API key then goes with the Claude Code Analytics API, the Analytics API key goes with the Claude Enterprise Analytics API, and each API reports its own data.